**Five mistaken assumptions about hill-climb reporting**

These corrections apply to the `/claude-api hillclimb` loop, which changes a Claude-powered app in rounds and scores each variant on a fixed eval. A variant's files live in `vN/`.

**"`narrative.md` gains a new entry each round."** It is overwritten in full after each scored round, as a snapshot of where things stand. The status table stays at the top, and a single short model-written paragraph on the current winner and the reason follows it.

**"The paragraph describes the latest round."** Its scope is every harness change to date and the effect of each. Writing it means reading all the `vN/change.md` rationales and all the `vN/summary.json` results.

**"A headless run leaves no per-round record."** The table at the head of `narrative.md` is that record, and it is written to disk whether or not anyone is watching a chat. A resumed session or a returning user gets the state of play in one screen, through the full viewer's NARRATIVE panel, which renders the file, or by opening the file when the full viewer is absent.

**"The markdown table must always be pasted into chat."** With the full viewer, a pointer to `report.html#tab=summary` replaces it. That tab is the identical table, made sortable, with the diff drawer a click away. Pasting is needed with the lite report.

**"Cost columns require the full viewer."** `$/run` and `spend` rest on `cost_usd`. The full viewer derives that value when it is on disk. Otherwise it is calculated row by row from `model` × `usage`.